**Stopping work that runs on a schedule**

Jamal looks after Claude for Government at a water utility. Several engineers have set Claude Desktop to run tasks on a schedule, and credit is being used faster than he planned. He has been emailing people one at a time, asking them to turn their own off.

A single admin setting does the job. Release 2026.10.14.1 added **Scheduled tasks** under Config > Product availability. It shipped on by default, and turning it off stopped scheduled tasks in both Cowork and Code on Claude Desktop 2.110.0 or later.

Jamal goes to Config > Product availability and turns **Scheduled tasks** off. The effect covers Cowork and Code alike, so engineers using either are affected. He should also check app versions across the team, because the setting is stated to work from Claude Desktop 2.110.0 onward.